**"ISO C++17 does not allow dynamic exception specifications"**

"ISO C++17 does not allow dynamic exception specifications" is a compiler error listed for the Zoom Video SDK for Linux in the Zoom plugin's build-errors guide. The Zoom plugin is a partner-built Claude plugin in Anthropic's knowledge-work-plugins repository. The guide states that the SDK requires C++17, and its solution for this error is to set that standard in CMake and mark it as required:

```cmake
set(CMAKE_CXX_STANDARD 17)
set(CMAKE_CXX_STANDARD_REQUIRED ON)
```